An architecture firm is ending a pilot of a drawing-analysis agent and wants its Kubernetes cluster cleared. The pilot ran on self-hosted Claude Managed Agents, and designers assume that reports from sessions finished months ago are safe somewhere.

They aren't safe from the uninstall. The procedure deletes two namespaces, `cma` for the dispatcher and sandboxes and `cma-server` for the servers, along with all of their contents. That covers Secrets, the `/workspace` volumes of sessions, and any database that lives in either namespace. A session's age makes no difference, because every session loses its files.

A database outside those two namespaces is left untouched, so the firm's external PostgreSQL instance remains. Before running any uninstall command, the administrator should ask the designers which files matter and copy those files out.